If a Claude Cowork draft doesn't follow your preferred structure or voice, give Claude something to imitate by placing an example you like in the working folder. If you want to know which parts of the draft deserve your attention first during review, have Claude mark its doubts. The wording to append to the prompt for that is "flag anything you're not confident about".